**Q: I administer Claude Desktop on 3P and want to disable scheduled tasks for the organization. I assume Claude's reminders are separate and will keep working?**

They won't, because one key controls both. In Claude Desktop on third-party (3P), the `scheduledTasksEnabled` configuration key turns scheduled tasks on or off in the Claude and Code tabs. Setting it to `false` also turns off reminders, which Claude sets to remind a user of something or to check on work later.

With the key set to `false`, Claude can't set new reminders, and reminders that are already waiting aren't sent. A user who asked Claude to check on something tomorrow won't get that follow-up if you set the key to `false` today.